Telling traditional SEO (search engine optimization) results apart from AI-generated responses is a stated capability of a brand analytics plugin for Claude. The same plugin is described as "allowing for comparison across locations and languages," so location and language are the two dimensions named for comparison. Both capabilities appear in the Claude marketplace listing on claude.com for the Conductor MCP server.